A model switch happens when a router or fallback moves an ongoing conversation from one model to another. In Messages API code migrating to Claude Haiku 5.5, such routing logic should go on sending the conversation's whole history with each request. Developers checking these paths should also know that some switches between models drop the reasoning that the conversation has accumulated.